Storage, keys, Transcripts, and Safety Cases are Enterprise Frontier Safeguards (EFS) topics that customers on Google Cloud's Agent Platform should raise with their Anthropic account team. The reason is that Anthropic's other EFS documentation pages describe the Claude Console. The same account team also provides access to EFS, which is in beta on Agent Platform, along with its setup guide.